Before a product launch, Hana, a platform engineer at a retailer, wants to know how much headroom each of the two Claude models she calls has left. So far she has estimated it by dividing daily totals by the minutes in a day, which hides the bursts.

The Claude Console has a separate rate limit use section on the Usage page (platform.claude.com/usage). It shows input and output tokens per minute against the overall rate limit: ITPM (input tokens per minute) or OTPM (output tokens per minute). The figures are displayed per model. To switch, Hana clicks the dropdown in the upper left corner of that section and picks the other model, which brings up its rate limit metrics. She checks each model in turn. Access requires the Developer, Billing, or Admin role.